Five times the context tokens and double the synchronous output tokens come with a move from the deprecated Claude Opus 4.5 to any current model. The older model stops at 200K tokens of context (roughly 150k words) and 64K tokens of output. A 1M-token context window and a 128K max output on the synchronous Messages API are common to Claude Haiku 5.5, Claude Sonnet 5.6, Claude Opus 5.6 and Claude Fable 5.2.